An on-call operator at a small analytics firm finds that her webhook server was down for part of the night. Several agent sessions were started during the outage, and she assumes she will have to replay each lost notification by hand.

With the Daytona demo from the anthropics/claude-quickstarts repository, she does not. The `session.status_run_started` webhook that reaches `daytona_webhook.py` is only a wake-up signal. The sessions themselves wait in the self-hosted environment, which works as a queue, and each delivery drains everything queued there using `client.beta.environments.work.poller(drain=True, auto_stop=False)`. One delivery therefore recovers any that were missed: once the server is back and a new delivery arrives, the app claims the waiting sessions along with the new one and gives each its Daytona sandbox.